`contact_center_inbox:read:admin` and `contact_center_inbox:write:admin` are Zoom classic OAuth scopes for contact center inboxes, as documented in the Zoom plugin's classic scopes reference in anthropics/knowledge-work-plugins. The read scope covers listing inboxes, getting an inbox, listing an inbox's messages, listing an account's inbox messages and getting the inbox email notification list. The write scope covers creating an inbox, updating an inbox, deleting inboxes, updating an inbox email notification and deleting inbox messages.